**Catching mistakes while Claude is still writing**

A freelance web developer, Tomás, lets Claude Code build out the forms and handlers for a client's booking site. His habit is to reread everything on Friday and hunt for security slips, by which time he has forgotten the context of Monday's work.

The security guidance plugin for Claude Code fits this need. It is the in-session layer among Claude's security tools: it reviews code as Claude writes it, catches common vulnerabilities in that code, and those issues get fixed in the same session.

Tomás should not confuse it with the Claude Security plugin, a separate plugin that runs an on-demand, multi-agent deep scan of a whole repository or a diff. The security guidance plugin covers the code Claude is writing; the deep scan is the layer to use when he wants the existing codebase examined.